**What accuracy can a better document-answering pipeline reach?**

Marisol runs support for a bicycle parts wholesaler. Her help bot pulls passages from product manuals before answering, and she wants a realistic benchmark before she funds improvements. The technique behind her bot is Retrieval Augmented Generation (RAG), which lets Claude draw on internal documents to answer domain-specific questions.

The Claude Cookbook guide "Retrieval augmented generation," published July 2, 2024, gives her a reference point. It uses the Claude Documentation as its knowledge base. Its Level 3 pipeline, summary indexing plus re-ranking with Claude, reached an end-to-end accuracy of 0.81 (81%) on 100 questions, compared with 71% for basic RAG.

That recorded run used Claude 3 Haiku to generate answers and Claude 3.5 Sonnet to judge them. Absolute values will differ on current models, so Marisol should run the evaluation herself before setting a target.